**Will Claude Tag use my own Google Drive login when I talk to it in Slack, and who controls that?**

You control it. Claude Tag, Claude working in your team's Slack, can draw on your personal connectors, which are the tools linked to your own claude.ai account. Each user manages these on claude.ai for themselves. They decide which of your tools apply in your one-to-one direct messages with Claude Tag. In a Slack channel or group DM, your connectors come into play only after you allow it, and then only for a task you asked for. Claude Tag never uses them for anyone else's request, and they don't do the channel's shared work.